A genealogy app saves a fresh agent definition for each family branch it researches, uses it once, and leaves it behind. The pile of single-use definitions keeps growing.

Inline agents in Claude Managed Agents (beta) remove that step. An inline agent is never saved. The agent that the session runs defines it while delegating, or a workflow (a program that runs many agents in the background) defines it and writes a system prompt for each one.

An inline agent borrows the model, tools, MCP servers, and skills of the session's agent. A branch researcher therefore has the same archive tools as the lead, and a helper that needs a different model should be a saved, listed agent.

Two switches in the `multiagent` block control this: `subagents.inline_agents` and `workflows.inline_agents`. With the `multiagent_20261001` type both start on. Amazon Bedrock accepts only the `coordinator` type.